A private GitHub plugin source that sits outside its marketplace shows up in a validation report as not found or as requiring a GitHub sign-in, because the fetch is made anonymously. An external source hosted somewhere other than GitHub is never retrieved during the check, and the report says its check waits until the real synchronization into claude.ai. Both behaviors belong to Validate Plugin Marketplace Repository (`POST /v1/organizations/plugin_marketplaces/validate_repository`) in the Plugins API, which only Claude Enterprise organizations without HIPAA readiness enabled can use.